An insurance-quote comparison site is porting its Claude-powered FAQ responder from C# to Go, with both versions calling Claude in Microsoft Foundry during the switch. The developer doing the port needs to know which dependency in Go replaces the one in the old project.

The C# version gets Foundry support from a dedicated package in Anthropic's C# SDK:

```bash
dotnet add package Anthropic.Foundry
```

In Go, the counterpart is the `foundry` package under the `v2` path of Anthropic's Go SDK:

```bash
go get github.com/anthropics/anthropic-sdk-go/v2/foundry
```

The new responder will sign in with Microsoft Entra ID, and for that authentication method the Go project also needs the Azure Identity library:

```bash
go get github.com/Azure/azure-sdk-for-go/sdk/azidentity
```

A Go service that does not use Entra ID authentication can skip the `azidentity` command.